**Rebuilding everything for each visitor**

Aisha inherited a bookstore assistant whose Python code redefines the model, prompt, tools and container each time a visitor opens the chat. She wonders which of these pieces have to exist and which can be shared.

Every session in Claude Managed Agents, currently in public beta, needs two things. The agent is the model, system prompt and tools. The environment is the container that the agent runs in. Both can be created once and reused across many customers and sessions.

Aisha moves the creation calls into a one-time setup step and keeps the resulting objects. With `client` as an `Anthropic()` client from the Python SDK, and `agent` and `environment` from that setup, each visit starts only a session:

```python
session = client.beta.sessions.create(
    agent={"type": "agent", "id": agent.id, "version": agent.version},
    environment_id=environment.id,
    resources=[memory_resource],
)
```

Here `memory_resource` is the entry that attaches this reader's memory store, the container holding their saved preferences.